**Q: I'm writing a stdio MCP client and all messages arrive on the same pipe. How do I tell which listen request a notification belongs to?**

Read `io.modelcontextprotocol/subscriptionId` from the notification's `_meta`. In the Model Context Protocol (MCP) specification version 2026-07-28, all notifications delivered on a subscription stream carry this field, and its value is the JSON-RPC `id` of the `subscriptions/listen` request that opened the stream. If you sent the request with `"id": 1`, the acknowledgment and each later notification carry subscription ID `1`. Because stdio puts all messages on a single channel, clients on that transport MUST use this field to match notifications to their originating subscription.